**CMEK in the Claude Admin API: three calls in sequence (Python)**

CMEK stands for customer-managed encryption key, and the Admin API sets one up in a fixed order under `client.beta.organization`. `external_keys.create` registers the key, `external_keys.validate` validates it by ID, and `workspaces.update` attaches it to a workspace. Claude Platform on AWS differs: it uses another client and has no validate step.

```python
key = client.beta.organization.external_keys.create(
    display_name="prod-key", geo="us",
    provider_config={"type": "aws", "kms_arn": "arn:aws:kms:..."},
)
client.beta.organization.external_keys.validate(key.id)
client.beta.organization.workspaces.update("wrkspc_...", external_key_id=key.id)
```